**I'd like a skill to tell me how many inquiries came in. What should it strip out first, and what happens if there's nothing left?**

The Gmail inbox traps guide in Anthropic's Small Business plugin asks for two rounds of filtering before anything counts as inbound human mail. Storefront and processor senders go first. Bulk and transactional senders go next, recognizable by patterns such as these:

```
no-reply
noreply
notifications@
store+
learn@
ads-
```

The list is illustrative, and similar senders are filtered too. If no thread survives both rounds, the skill should say plainly that the number is zero. The guide also forbids passing off a raw thread count as inquiry volume.